**Can I see what Claude Code is going to change before it touches my files?**

Yes. Press **Shift+Tab** in Claude Code to enter plan mode. In plan mode, Claude describes the changes it intends to make and asks for your approval before executing them, so you read the plan first and the edits come afterward.

This is useful if you're wary of letting an AI tool work on production code. Plan mode combined with normal diff review means nothing gets applied that you haven't inspected, which is the same standard you would hold any pull request to. To see how it works, enter plan mode on a real file from your project, describe the change you want, and read the plan Claude proposes.